Code Review, a Claude Code feature, was built because Anthropic needed a reviewer it could trust on every pull request (PR). In its announcement of March 9, 2026, Anthropic said code output per Anthropic engineer had grown 200% in the previous year and that code review had become a bottleneck. It said it heard the same from customers every week: developers were stretched thin, and many PRs got skims rather than deep reads.